Sofia, a founder doing her own sales, has a first call coming up with a company called Northwind. She has connected Salesforce in Claude Cowork and put her notes and the company's 10-K filing into a folder that Claude works from, but she is stuck on what to type.

This prompt produces a one-page account brief in Claude Cowork:

```
Build a one-page account brief on Northwind. Pull from Salesforce, recent news, the 10-K, their exec LinkedIn posts, and our last call notes. Cover what they do, what's changed in the last quarter, where we fit, and three openers for the first call. Save it to the account folder.
```

It names the sources, lists the sections, sets a time window and says where to save the result. The prompt works without the Sales plugin, and Sofia can swap in another company's name for her next prospect.